Preserved thinking is a model property that makes edits to a Claude Messages API conversation risky. Once a request has been sent, its `system` prompt, its `tools` and its messages should stay the same for the rest of the conversation. If any of them change, sending `thinking` blocks (content blocks from earlier responses) back to a model with preserved thinking can return a 400 error.